`coworkTabEnabled`, `chatTabEnabled` and `chatAdvancedFileAnalysisEnabled` are deprecated Claude Desktop settings in third-party (3P) deployments. Version v5.11492.0 (2026-11-12) removed the in-app deprecation warning about them, though versions 4.16336.0 to 5.1231.2 can still show it from November 17, 2026. From version 4.16336.0 on, the app stops reading these three settings at 12:00 PM PT on December 17, 2026.